Step 2 of a Claude cost-reduction search is the model×effort walk, which compares combinations of model and effort level, and it has a round-0 diagnostic. The diagnostic's inputs are output-token share and turns per task. Both are read out of the transcripts of the baseline repeats, the reruns of the unchanged config that establish the noise bar (the size a delta needs to be believed).